A user waiting on a long answer from Claude Opus 5.6 benefits from quicker generation, and Claude Platform sells that at a premium: as much as 2.5 times the output tokens per second. The premium rates stay constant over the whole context window, even past 200k input tokens. Work submitted through the asynchronous Batch API cannot use the option. The feature is called fast mode, and the platforms that offer it vary by model.